A backend developer at a travel company wrote his own small proxy that rebuilds each request and drops headers and body fields it doesn't recognize. Since Claude for Excel was pointed at it, the add-in has worked poorly.

One thing to check is the version value. A gateway for the Claude Office add-ins (Claude for M365) must pass it upstream, and its location depends on the `gateway_api_format` set in the manifest:

- With `anthropic`, the gateway must forward the `anthropic-version` request header to the upstream provider.
- With `bedrock` and `vertex`, the SDK places `anthropic_version` in the request body instead, and the gateway must preserve it there.

The header name uses a hyphen and the body field uses an underscore. Failing to forward the header or preserve the field may reduce functionality or prevent the add-in from working.